Grace leads developer tooling at a game studio that keeps its Claude Code plugins in a GitHub repository. She currently sends new hires a wiki page listing which plugin suits which project, and she wants Claude Code to recommend them during work.

One `managed-settings.json` can register the studio's marketplace and enable its suggestions:

```json
{
  "extraKnownMarketplaces": {
    "your-marketplace": {
      "source": {
        "source": "github",
        "repo": "your-org/your-marketplace"
      }
    }
  },
  "pluginSuggestionMarketplaces": ["your-marketplace"]
}
```

The `extraKnownMarketplaces` entry declares the GitHub repository as the source for that name, which every marketplace other than the official Anthropic one needs in some form. The `pluginSuggestionMarketplaces` list allowlists the same name for suggestions. Grace substitutes her own marketplace name and repository. Each plugin to be suggested also needs a `relevance` block with at least one signal in `marketplace.json`.